A professional sports league wants a record of the instructions setting that Claude has at the workspace level in its officials' Slack workspace, saved to a file before each season. The developer has only Slack's workspace ID and works in Python.

Two steps in the Claude Tag API cover it. The API is in beta and open to Claude Enterprise organizations only. First, List Slack Workspaces filtered by `slack_workspace_id` returns the workspace, provided it is set up, along with its `slws_` ID. Second, Get Slack Workspace takes that `slws_` ID:

```python
import anthropic

client = anthropic.Anthropic()

workspace = client.beta.organization.claude_tag.slack_workspaces.retrieve(
    "slws_011CZkZnWa7xPc3uJfZe5LgT"
)

print(workspace.settings.instructions)
```

The returned workspace object has the same fields as a channel object, including settings and their sources, so the archive can store more than `instructions`.